A data analyst at an insurance company selects the Default row in Claude Code's `/model` picker, and this appears instead of a confirmation:

```text
Can't switch to the default model: your organization's managed settings block it (claude-opus-4-6) in "deniedModels", and none of the models they allow can be used as the default instead. Ask your administrator to update "deniedModels" or "availableModels".
```

The mention of `deniedModels` points to a deny list in the organization's managed settings. The Default option resolves to a specific model, here `claude-opus-4-6`, and that model is on the list. Claude Code therefore refuses the switch, and the session stays on its current model.

The analyst has two ways forward. To change models now, he runs `/model` and picks, by name, a model that the organization allows. To make Default usable again, he asks his administrator to update `deniedModels` or `availableModels`.